Hiroshi inherits a Linux workstation setup where Claude Code's corporate launcher, the program that fronts the processes Claude Code starts from its own binary, is named in two places with two different paths. He needs to know which one counts, and whether his editor follows either.

The two places are the `processWrapper` setting and the environment variable `CLAUDE_CODE_PROCESS_WRAPPER`. They are equivalent, and the variable takes precedence when both are set. Their version floors differ: the variable requires Claude Code v2.1.208 or later, while the `processWrapper` setting requires v2.1.210 or later. The variable belongs in the `env` block of user or managed settings, and it is ignored on Windows.

The editor is a separate matter. The VS Code extension configures its own launcher through its `claudeProcessWrapper` setting, so Hiroshi sets the launcher there as well.